An IT administrator at a game studio gets a ticket from a build engineer: "I need a key so my script can read the Claude Code configuration for the art-tools group." The administrator has to decide which kind of key to hand over and which permission it must carry.

The script will call Get RBAC Group Claude Code Managed Settings, `GET /v1/organizations/claude_code/managed_settings/rbac_groups/{rbac_group_id}`, which retrieves one RBAC Group's Claude Code managed settings. The credential this endpoint accepts is an organization-level Admin API key with the `read:claude_code_managed_settings` scope. The administrator should check both points: that the key is an Admin API key at the organization level, and that it has that exact scope.

The studio must also be a Claude Enterprise organization, because the Claude Code Managed Settings API is in beta and limited to those. Each request needs the header `anthropic-beta: ce-claude-code-managed-settings-2026-10-06`.